The owner of a small print shop keeps her books in Xero, takes card payments through Square, and tracks staff hours on timesheets with no payroll software. She wonders whether an assistant can check and prepare payroll from that mix.

The plan-payroll skill in Anthropic's Small Business plugin can work with it. The skill builds on the ledger, meaning the accounting system, and it names five: MYOB, NetSuite, QuickBooks, Xero and Zoho Books. Other connections add detail: Gmail or M365 for mail, PayPal, Square and Stripe for payments, and either Gusto or QuickBooks Payroll for payroll. It also falls back to CSV and timesheet uploads.

For this shop, Xero supplies the forecast's foundation, Square adds payment detail, and she uploads the timesheets. With no payroll system connected, the chain ends in a validated run sheet that she keys in.